A platform engineer named Tomasz has an Admin API key for his Anthropic organization. He plans to use it in a new script that asks which workspaces a federation rule is turned on in.

That key is the wrong credential for this call. The Claude API's beta List Federation Rule Workspaces endpoint, `GET /v1/organizations/federation_rules/{federation_rule_id}/workspaces`, does not accept Admin API keys. It requires an OAuth access token carrying the `org:admin` scope.

Tomasz can get such a token by running `ant auth login --scope org:admin`, or through a workload identity federation rule. His script then sends the token as a bearer token in the `Authorization` header, in the form `Authorization: Bearer` followed by the token. With that credential, the endpoint returns every workspace where the rule is explicitly enabled.